To read a long list of results in pieces from the Claude Managed Agents beta API, a client sets a maximum page size and then hands back a cursor from each response. The page size goes in the `limit` query parameter. The cursor goes in the `page` query parameter, and its value comes from `next_page` (or `prev_page`) in a previous response. A page number is not what `page` expects, because the cursor is opaque. Most Managed Agents list endpoints follow this design, known as the `page` / `next_page` cursor scheme.